**`reason` and `worker_restart` on task notifications**

`reason` is an optional field on `SDKTaskNotificationMessage`, the TypeScript Agent SDK message about an ended background task, and it requires Agent SDK v0.3.273 or later. It says why a resumed Claude Code process closed a task that came from an earlier process. With the value `worker_restart`, the process running the task restarted in a Remote Control session or a cloud session, including a cloud session on a self-hosted runner. The status in that case is `"stopped"`.

```typescript
function wasRestarted(message: SDKTaskNotificationMessage) {
  return message.reason === "worker_restart";
}
```